What was the agent permitted to do? What did an external provider claim happened? What does verifiable evidence establish afterward? These three questions about a payment by an autonomous agent are the ones that OnChainDiligence is meant to help answer, as stated in its listing in the Claude marketplace on claude.com.